`managed-agents-2026-04-01` is the beta header for Claude Managed Agents, the beta feature that the Claude API restrictions on limited sandboxes are part of. Those restrictions concern where a call originates: the Claude API rejects some calls that come from cloud sandboxes configured with `limited` networking. The way to keep an affected call working is to move it out of the sandbox.